**Is Enterprise Frontier Safeguards open to everyone?**

*A friend said it's how you keep zero data retention after the Claude API replies that "your organization or workspace must have data retention enabled." Can any team use it?*

No, your organization has to qualify. Your friend has the purpose right: when a model requires 30-day data retention and your legacy zero data retention (Legacy ZDR) arrangement doesn't cover it, Enterprise Frontier Safeguards is one way to keep zero data retention.

Should you not qualify, two other routes also preserve it. For Claude Opus 5.6, check whether your organization can become eligible under Legacy ZDR. Or move to a model that doesn't require retention, for example Claude Opus 5.5.